Some spend limits have no numeric cap configured at their own scope, which is the thing the limit covers. The absence of a cap at one scope leaves open whether a limit applies, and the effective report answers that question. In the response of the Claude API's beta endpoint `GET /v1/organizations/spend_limits` (List Spend Limits), such a limit carries `null` where a decimal string would otherwise be:

```json
{
  "amount": null
}
```